A video studio's assistant has a custom tool that renders a trailer, a job lasting many minutes. Editors want that time to be useful: the assistant should look up music tracks, say how things stand, and respond when someone asks about a different clip.

Async tools on the Claude Messages API allow all three. Once the application answers the render call with a `tool_result` block carrying `status: "running"`, the conversation is free to continue. During the render, Claude can call the application's other tools, such as the music lookup. It can tell the editor what's happening, and it can answer the editor's next message. The render call stays open throughout. The application ends it later by sending a final `tool_result` block, one without the running status, that holds the render's outcome.